**Q: What exactly sets off the "Major action + urgency = stop" gate in the corporate-legal written-consent skill?**

Two conditions must both be true in this skill from Anthropic's anthropics/claude-for-legal repository. First, the action is a major one-off: M&A, financing, dissolution, a capital structure change, a change-of-control provision, a director election tied to a financing or M&A, a material real estate transaction, or any action that will appear in a future financing or M&A data room. Second, the request contains an irreversibility signal, meaning phrasing that commits the consent to signature on the same turn. Examples include "send for DocuSign," "sign today," or needing it before market open or closing. With only one condition met, the consent follows the skill's normal flow.